**So we're upgrading self-hosted Claude Managed Agents and had to detour into the GKE sandbox move to `v1beta1` halfway through. Do I verify the migration now or go back to the upgrade?**

Go back to the upgrade first. Finish the "Start the new release" part of the self-hosted Managed Agents upgrade guide before you check the migration. While you're there, run its `helm upgrade` for any sandbox chart that you neither switched to `v1beta1` nor reinstalled.

After that, do the check: confirm that a new session and an older one can each run a command. If one can't, the dispatcher's log is the place to look:

```bash
kubectl -n cma logs deployment/cma-dispatcher
```